PageUp and PageDown are not to be used for scrolling in the Claude Messages API computer toolset. That warning comes from the description of the action meant for the job, which scrolls the screen either at a specified (x, y) pixel coordinate or, with `coordinate` left out, wherever the cursor currently is. The action is `scroll`, with the input type `ComputerScrollInput`. An input that relies on the cursor's current position looks like this:

```json
{
  "scroll_direction": "up",
  "scroll_amount": 5
}
```